When you have exported memory from another AI provider and your Team or Enterprise organization is among the few still on Claude's legacy memory experience, you can open the import from the home screen or from settings. On the home screen, find the "Import memory to Claude" card and click "Get started". In settings, go to **Settings > Your Claude** (in the older layout, **Settings > Capabilities**), find the **Memory** section and select "Start import". Imports are experimental and run on the web and Claude Desktop.